**Sorting a crossword editor's notes into two piles**

At a puzzle publisher, the editing tool sends `claude-sonnet-5` the house rules for clue writing at the start of each chat, along with remarks like "make this Saturday's grid nautical." The developer senses that these notes don't belong in the same place.

The house rules belong in an Agent Skill, a reusable, filesystem-based resource that gives Claude domain-specific expertise in the form of workflows, context and best practices. A Skill is created once and loads on demand, so the same guidance does not have to be repeated across conversations.

The nautical theme belongs in a prompt, which is a conversation-level instruction for a one-off task. The test for each note is whether it will be needed again in later conversations: recurring clue conventions and review workflows go into the Skill, and this week's theme stays in the message.